Path-scoped rules and skills in Claude Code load only when relevant, which is why Anthropic recommends moving team-specific conventions into the former and procedures into the latter. The problem this addresses is wasted tokens and weaker adherence to important instructions, caused when each engineer's session loads lines unrelated to their task. Anthropic traces it to a shared repository's CLAUDE.md file, which expands as teams keep appending instructions while nobody deletes any.